If a travel company intends to serve its shopping agent from Claude Models on Google Cloud (Google managed), it should build on the Messages API runtime or the Claude Agent SDK runtime of the open-source Claude for commerce blueprint. Those two runtimes also reach Amazon Bedrock, Microsoft Foundry, and the Claude API, and either can be sent through the company's own gateway. The third option, the Claude Managed Agents implementation, runs on the Claude API, so it does not match a Google Cloud deployment.